**One setting for the `20260209` web tools**

An organization with zero data retention (ZDR) that moves to newer Claude web tools can leave its arrangement without noticing, because the API can't be relied on to block an ineligible feature. The fix is a field on the tool in the Messages API request:

```json
"allowed_callers": ["direct"]
```

It applies to `web_search_20260209`, `web_fetch_20260209` and later versions of each. What the field switches off is dynamic filtering, a capability that depends on code execution and is marked "No" for Legacy ZDR, Enterprise Frontier Safeguards ZDR (beta) and HIPAA readiness.